**Why a plausible-looking eval of a Claude app goes untrusted**

Forty generated test inputs can look realistic, and a grading rubric can read sensibly, yet the resulting eval of a Claude-powered application still earns no trust if its intended user never saw either one. Trust comes from that person looking at the inputs and agreeing that they represent the cases that matter, then looking at the grades and agreeing that they capture the right quality. These two approvals, one for the input examples and one for the grading method, are called the sign-offs, and every eval of a Claude application requires both.